A board-game rules helper stores each conversation as one growing string: a house-style instruction at the top, then player and assistant lines separated by marker constants. In 1.x of the `anthropic` Python SDK those markers, `HUMAN_PROMPT` and `AI_PROMPT`, are removed along with Text Completions.

The Messages call, `client.messages.create()`, takes the same material as structure. Instruction text placed before the first `HUMAN_PROMPT` moves to `system=`. Alternating `HUMAN_PROMPT`/`AI_PROMPT` turns become alternating `user`/`assistant` messages, and a single-question string becomes one `user` message.

```python
# Before
prompt = f"Answer in two sentences.{HUMAN_PROMPT} Can a pawn retreat?{AI_PROMPT} No.{HUMAN_PROMPT} And a king?{AI_PROMPT}"

# After
message = client.messages.create(
    model="claude-opus-5-6",
    max_tokens=256,
    system="Answer in two sentences.",
    messages=[
        {"role": "user", "content": "Can a pawn retreat?"},
        {"role": "assistant", "content": "No."},
        {"role": "user", "content": "And a king?"},
    ],
)
```